**My tools proxy object kept breaking message threads. Is that fixed?**

*I wrap my `tools` definitions in a lazy proxy that pretends to be a dict. On the second turn of a message thread in the Anthropic Python SDK, it got refused even though the contents were equal. Do I have to unwrap it?*

Not from version 2.21.0 (2026-12-14) onward. That release of the Anthropic Python SDK made message threads spend less time checking `system` and `tools` on each turn, and it changed how such objects are compared. An object that reports `dict` as its class without actually being one, such as a wrapping or lazy proxy, became compared as a mapping. An equal one passed on a later turn therefore continues the thread instead of being refused.